**Q: Can you sketch a realistic setup for a Claude agent that has lots of tools and also runs for a very long time? One feature doesn't seem to cover both.**

It doesn't need to, because the Claude Platform approaches combine, each solving a different part of the problem. Take an operations agent with a big toolset and lengthy sessions. It could use three together:

- **Tool search** loads fewer tool definitions, keeping the rest out of context until Claude asks for them.
- **Prompt caching** amortizes the cost of the definitions that remain. It lowers the price without reducing tokens in context.
- **Context editing** trims stale `tool_result` blocks as the conversation grows.

The first two deal with your large tool list, and the third deals with the long running time.